**Q: A colleague told me that if I ignore a grammar warning while building our Claude Office add-in manifest, the add-in won't complain later and the rule just won't do anything. That sounds harsh. Is it true?**

Your colleague is right. The Claude Office add-in reports two problems with `access_policies`, its JSON list of allow/deny statements: action slugs that it doesn't recognize, and a value that it can't parse. A statement that fails the grammar is handled differently, because the add-in drops it silently. The build-time check in the claude-for-msft-365-install plugin's build script is the only thing that catches such a statement. Fix every warning before shipping. Otherwise you deploy a rule that quietly never applies, for example a `deny` whose identifier carries two operators where exactly one is allowed.